The session event stream in Claude Managed Agents (beta) is how an application communicates with a session while it runs. It serves to send events, to stream responses, and to interrupt or redirect the session. Permission handling shows it in use: a `bash` call paused under an `always_ask` policy appears on the stream as an `agent.tool_use` event, and the application answers by sending a `user.tool_confirmation` event that allows or denies the call.